A spreadsheet assistant has a side panel that shows users what the model is considering while it builds a formula. The developer also added a shortcut: the code scans that same text for phrases and uses them to decide which step to run next. The product is now moving from Claude Opus 4.8 to Claude Fable 5.2 (`claude-fable-5-2`).

The text comes from the `thinking` field of Messages API responses. On Claude Fable 5.2, any code that parses the `thinking` field should treat it as display text only. The side panel is a display use and can stay. The phrase-scanning shortcut treats the field as something more, so it should be removed during the migration.

To give the panel something to show, the request sets `thinking.display` to `"summarized"`. With that value, Claude Fable 5.2 returns readable summaries that the panel can render.